**ANSI escape codes in Claude Code status line scripts**

ANSI escape codes add terminal colors to the text that a Claude Code status line script prints. `\033[32m` is green, `\033[33m` is yellow, and `\033[0m` resets to the default. The Bash example stores them in variables and prints with `echo -e`, while the Node.js example spells the same codes `\x1b[32m`, `\x1b[33m` and `\x1b[0m`.

```bash
GREEN='\033[32m'
YELLOW='\033[33m'
RESET='\033[0m'
echo -e "${GREEN}+2${RESET}${YELLOW}~1${RESET}"
```